**Q: A regulator we watch just put out an RFI, and my boss asked me to run it through the regulatory-legal plugin. If there's no rule yet, what useful thing does `policy-diff` tell us?**

A: For an RFI (request for information) or an ANPR (advance notice of proposed rulemaking), the `policy-diff` skill in claude-for-legal has Claude write a pre-positioning analysis covering three points. It names the policies that will likely need to change once a final rule issues, with the understanding that they don't need to change today. It flags whether any of the issue areas intersect with your company's practice in a way that warrants a comment letter. It also notes the comment deadline and your team's comment-decision owner, read from `~/.claude/plugins/config/claude-for-legal/regulatory-legal/CLAUDE.md`.